`sandbox.function_freeze` is an attribute on `agent.query`, the per-turn root span that the Claude for M365 add-in (Claude for Excel, PowerPoint, Word, and Outlook) sends to a custom OpenTelemetry collector. Its value is `on` or `off`, showing whether an extra protection for the scripts Claude runs was active in that task pane. A value of `off` needs no action. The add-in does not set the attribute until the task pane has run its first script.